**The preserved thinking check and client-side pruning**

The preserved thinking check, on Claude models that run it, treats a client-side change to an earlier tool result as an edit to history. Collapsing that result invalidates every thinking block after it, and the next Claude API request can be rejected. There are two ways to trim context on those models: use the server-side edits (context editing, which clears stale content, or compaction, which summarizes older turns), or drop the affected thinking blocks when you prune.